An eval may report that everything is fine while production behaves differently, because the configuration that was tested is not the configuration that shipped. An explicit diff between the two exposes the mismatch, and five things belong in it: scaffolding, temperature, model version, tool definitions and the system prompt. The eval-audit-and-sweep skill from Anthropic's "Picking the Right Model" workshop rates this failure as very common and assigns the diff to Claude in its audit checklist item "Eval config matches production config".